Before letting colleagues type plain questions and trust the database queries that come back, a skeptical analytics lead asks for a number showing how often the translation is right.

The figure he can cite appears in Anthropic's case study on Snowflake. It says that with Claude, Snowflake enables greater than 90% accuracy on complex text-to-SQL tasks. Text-to-SQL means turning a question written in ordinary language into SQL, the language used to query databases. The case study attaches a condition that he should repeat whenever he quotes the result: the accuracy is based on internal benchmarks. It also applies specifically to complex text-to-SQL tasks. The capability shows up in Snowflake's Cortex Analyst, into which Snowflake integrated Claude and which converts natural language queries to SQL on complex databases.